A defense attorney has found an old conference paper that seems to describe the patented device, but the date on it is unclear and she doesn't know whether it can count against the patent. When mapping prior art, the `/claim-chart` skill in Anthropic's litigation-legal plugin tells Claude to flag whether the reference qualifies as prior art at all. The check looks to §102(a)(1), (a)(2) and (b), and to the cutoffs under the AIA versus pre-AIA regimes. The patent's priority date, collected at patent-mode intake, establishes the §102 bar. If the reference's status isn't obvious, Claude is to mark it:

`prior-art-status: needs-evidence`

Her paper would carry that mark, which tells her that qualification still has to be shown even if the content maps well to the claim.